Before a weekly meeting, a general counsel wants one page that separates what is late from what is coming, what is done and what nobody knows. Running `/corporate-legal:entity-compliance --report` with the entity-compliance skill of the corporate-legal plugin (anthropics/claude-for-legal) gives her a report, headed with the date and company name, in six sections:

- Overdue lists entity, state and filing type with the date it was due.
- Due within N days lists upcoming filings with the due date and the registered agent; N defaults to 90.
- Recently filed covers filings made in the last 90 days.
- Unknown status covers filings with no information, to be confirmed with the registered agent.
- Agent-managed covers entities whose filings a local agent handles.
- Good standing shows how recently entities' standing was confirmed.

Each section except good standing carries a count in its heading.